To pull stock tables from a supplier's portal faster, a developer of a warehouse tool wants Claude to run scripts in the page. The browser sits in a container with open internet access.

The member that runs scripts in the beta browser toolset of Anthropic's Python and TypeScript SDKs is `javascript_exec`, and it is off by default. Don't enable it unless egress rules, network rules on outbound traffic, limit the browser's connections to the hosts the task needs. A script can send the page's content to any address the browser can reach, and the URL policy checks only the URL in a `navigate` call.

So the developer first restricts the container's network to the hosts the portal task needs. Only then does he pass `configs={"javascript_exec": {"enabled": True}}` to his driver's constructor, along with a `confirm` callable, since enabling the member without one raises a configuration error.